The end date of a Security posture attestation is assigned when someone saves it in claude.ai. An attestation is a person's recorded statement of how the organization stands on a recommended security control. Security posture sets the end date to fall 90 days after the save. The person saving has an alternative: choosing to save without an end date, in which case the attestation receives none.